**Q: When a Plugin gets uploaded and nobody names a marketplace, where does it go? I listed our marketplaces through Claude's Plugins API and can't find any default one.**

It goes to the organization's library marketplace. That is a plugin marketplace owned by the organization with the source `manual`, meaning its Plugins are uploaded, and it receives uploads that don't name a marketplace.

The library marketplace doesn't exist from the start. It is created the first time something is put in it, and `GET /v1/organizations/plugin_marketplaces` includes it only from that point on. If nothing has been placed there yet, its absence from your list is expected. After the first item lands, filtering with `owner_type=organization` and `source=manual` narrows the results to the group that contains it. The Plugins API is limited to Claude Enterprise organizations.